**No identity token to exchange, but a session to create**

Some developers have nothing set up to swap a workload identity token for an access token, which is the Workload Identity Federation route, and still need to start a Claude Managed Agents (beta) session for a self-hosted sandbox. That session request isn't tied to federation, since more than one kind of credential is valid on the Claude API. An accepted alternative to the federation access token is an API key.